Endpoint URLs for Inference hooks (Claude Enterprise only) are used exactly as the administrator configures them. Anthropic sends an HTTPS `POST` to the whole URL and appends no fixed path suffix, so the AI security server that returns allow or deny verdicts can listen on whatever path is convenient. Two related conditions apply: the configured URL has to be the final destination, and the server has to respond without redirects.